**Comparing Usage Conditions Across Four Skills in MongoDB Atlas (Managed MCP)**

Several skill descriptions in the MongoDB Atlas (Managed MCP) plugin, which is listed in the Claude marketplace, say when a skill should be used as well as what it does. Four of them draw that line in four different ways.

| Skill | Subject | Condition in its description |
|---|---|---|
| `mongodb` | Official skill for MongoDB and Atlas | Use before choosing a database or tech stack |
| `mongodb-search-and-ai` | Atlas Search, Vector Search, Hybrid Search | Use for any question about MongoDB search |
| `mongodb-query-optimizer` | Query optimization and indexing | Use only when the user asks for optimization or performance |
| `mongodb-qe-size-estimation` | Storage and memory impact of encrypting fields | Do not use for CSFLE collections |

The condition on `mongodb` concerns timing. It applies ahead of a technology choice, including when someone starts an app or service or adds storage to an existing one.

For `mongodb-search-and-ai` the wording is broad, with "ANY" in capitals. Its coverage spans full-text search through Atlas Search, semantic search through Vector Search, and Hybrid Search.

By contrast, `mongodb-query-optimizer` is restricted by what the user asks. Questions about how to optimize a query, how to index it, or why it is slow qualify.

The condition on `mongodb-qe-size-estimation` depends on the collection. The skill estimates how much encrypting fields affects storage and memory in collections that have Queryable Encryption (QE) enabled. Collections that use Client-Side Field Level Encryption (CSFLE) are excluded.